**Prefill in the Claude Messages API**

Prefill means making the last item in `messages` an `assistant` message. The response content then continues immediately from that text, which constrains part of what the model says:

```json
[
  {"role": "user", "content": "What's the Greek name for Sun? (A) Sol (B) Helios (C) Sun"},
  {"role": "assistant", "content": "The best answer is ("}
]
```

Not every model supports prefill. On a model without support, a `POST /v1/messages` request ending with a partial `assistant` response returns a 400 error.